Helpful error messaging from Anthropic during debugging was one thing an engineer noted about bringing Claude into the product suite of Clay, a sales outreach platform. She described the integration as straightforward and judged that Claude's creative ability and speed beat many other models Clay was considering, without naming a version. The engineer was Maggie Williams, quoted in Anthropic's Clay case study, where Claude 3 Haiku is the featured model.